**413 and 400: one code for each Files API storage limit**

The "file too large" error, status 413, enforces the Files API's limit on a single file, which is 500 MB. The "storage limit exceeded" error, status 400, enforces the total for an organization, which is 1 TB. The first concerns the size of one file, and the second concerns everything the organization has stored through the Claude API's Files API. Because the codes differ, a client that treats only 413 as a size problem will miss the organization-wide limit.